`model_overloaded_error`, `model_rate_limited_error` and `model_request_failed_error` are the three model-failure types in `session.error` events of Claude Managed Agents (beta, Claude API). `model_overloaded_error` means the model is currently overloaded, and it is emitted after automatic retries are exhausted. `model_rate_limited_error` means the model request was rate-limited. `model_request_failed_error` means a model request failed for a reason other than overload or rate-limiting. All three include a `message` and a `retry_status`.